Tool descriptions, in tool use with the Messages API, are the text a developer writes for each tool they define for Claude. A description should tell Claude when to use that tool. Writing descriptions this way is the first skill listed for the Claude Academy course "Tool use with the Messages API", which is meant for developers whose tool use already works but shows problems such as Claude picking the wrong tool.